**I keep seeing `approve(event)` in Java snippets for Managed Agents. What do I import to get it? And what should it do in an overnight job?**

There is nothing to import: `approve` stands for a function you write. When a Claude Managed Agents tool call pauses with the evaluated permission `ASK`, your application makes the decision, either by asking a person or by applying a rule of its own. In an unattended run such as your overnight job, deny the call. The boolean then maps onto the Anthropic Java SDK's confirmation event:

```java
var confirmation = BetaManagedAgentsUserToolConfirmationEventParams.builder()
    .toolUseId(event.asAgentToolUse().id())
    .result(approve(event)
        ? BetaManagedAgentsUserToolConfirmationEventParams.Result.ALLOW
        : BetaManagedAgentsUserToolConfirmationEventParams.Result.DENY)
    .build();
```

Add it to `EventSendParams` with `addEvent` and send it through `client.beta().sessions().events().send(...)`.